**Q: When a browser action opens a new tab, where do I put its title and URL for Claude's beta Messages API? And what if the call that opened it failed?**

The title and URL go on the tab's entry in `tabs`, the list of all open tabs in the `browser_state` block. The `tab_opened` item in `state_changes` carries only the `tab_id`, and that same `tab_id` must be present in `tabs`.

```json
{"type": "tab_opened", "tab_id": "tab-2"}
```

Use `tab_opened` only for a tab that this call opened and that is still open when the call ends. It is the creation delta of the inventory and not an event log.

If a failed call opened a tab, don't send a late `tab_opened` afterwards. The tab simply shows up in the `tabs` inventory of the next result.